A figure over 100% can result from dividing a fund position's commitment, called and unfunded amounts, since these are reported independently and are not meant to tie. For that reason the three stay separate in the brief, unreconciled, with no calculated "% funded". If a platform supplies its own paid-in percentage, Claude uses and cites it; otherwise the percentage is left out. Similarly, only one of two differing value figures is shown, identified as such. The `/alts-brief` skill in Anthropic's Claude for Financial Advisors plugin sets these rules.